**Briefing: the analysis that precedes a claude-tag-oncall time chart**

Anthropic's claude-tag-oncall plugin specifies, in `references/charts.md`, analysis for Claude to complete before drawing a time chart, the figure that explains where one subject's elapsed time went.

**Lanes.** The subject is divided into the layer roles it really has, from the outside in: caller, scheduler or control plane, worker, child tasks, deliberate waits and retries, external dependencies. Lane names use the subject's vocabulary. A missing role is dropped, because an empty lane is never drawn. Every lane's timeline rests on that layer's own primary source, and Claude is to say which sources it used. Neighbouring lanes are checked against each other: an outer interval must bracket the inner work it caused.

**Verdict.** The null hypothesis comes first. Ahead of any chart, Claude is to state whether anything is actually stuck and as of what time.

**Buckets.** Each interval of the window belongs to exactly one category:

- working
- waiting on its own child tasks
- start-up, from submission until the first visible work, a number that is always stated
- deliberate waits, such as sleeps and backoff
- waiting on infra
- blocked on a person, such as an approval gate or requested input, stated even at zero
- stuck or retrying without progress
- unaccounted

**Standard of evidence.** The word "stuck" comes with an explicit threshold, defined as no progress in the layer's own source for far longer than its typical step. The biggest bucket and each problem are explained by a mechanism in units native to the layer. Service time is given in requests/s or ms per request, a download or clone in bytes, and a retry loop as attempts × timeout. A problem attributed to infra is classed as specific to this subject or fleet-wide, supported by at least one comparison sample.